**Briefing for a finance partner: why our Claude budget waits on a measurement**

**Can we budget from Anthropic's published results?** They are a starting point only. They reflect list prices on the day of measurement and drift as models and prices change. Properties of our own workload also shift them: how often tasks escalate, how long the transcripts run, and how cleanly the tasks split into parts.

**What do the published results suggest about Claude Fable 5.2?** On Anthropic's internal defect-search benchmark, Claude Fable 5.2 working alone from `low` to `high` effort outscored Claude Opus 5.5 alone at `high` by 1.6 to 5.9 points and cost 1.5 to 2.4 times as much. Compared with its predecessor Claude Fable 5.1 alone, it scored higher for less money at every level: 3.6 points higher and 32% cheaper at `low`, 3.8 points and 37% at `medium`, 6.1 points and 21% at `high`.

**How will we get our own number?** We follow Anthropic's four-step method. First, we sample tasks from production logs in the proportions of real traffic and score them. Second, we baseline the model tiers at several effort levels. Third, a multimodel strategy is added only if a gap remains that effort cannot close. Fourth, the winner runs in shadow on a slice of traffic before cutover, and the suite keeps running afterward.

**What counts as the cost of a task?** Each response's `usage` holds five counts with separate rates: uncached input, 5-minute cache writes, 1-hour cache writes, cache reads, and output. We add them over all of a task's requests, and the Usage and Cost Analytics API gives the aggregate. Requests with `usage.speed` equal to `"fast"` take fast mode rates. Claude Haiku 5.5 requests are rated by prompt length, which includes cache reads and writes.